At what moment does a server-side conversation start to exist when Python code uses message threads, the beta feature of the Claude Messages API? It starts with the first message sent, and every message after that extends the same thread through a continue request. Building the helper beforehand involves no API request at all. In the `anthropic` SDK, version 2.2.0 or later, the building step is `client.beta.messages.thread(...)` and the sending step is `thread.send(...)`.

```python
thread = client.beta.messages.thread(
    model="claude-opus-5-6",
    max_tokens=16000,
)
# The API has received nothing so far.
thread.send({"role": "user", "content": "Hello"})  # the thread now gets created
```